Writing a runbook for a Saturday cutover, the on-call engineer at a meal-kit company needs the exact order for moving the menu-planning agents to a different model provider. Their self-hosted Claude Managed Agents server runs on Docker Compose.

The change takes four steps:

1. Put the provider's `inference:` block in the server's settings file.
2. Give the server that provider's credential.
3. Restart the servers.
4. Check the provider.

Step 3 has a catch on Docker Compose. A restart does not reread `.env` or `docker-compose.yml`, so if step 2 edited either file, the new credential would never reach the server. In that case the runbook replaces the restart with:

```
docker compose up -d
```

When neither file changed, an ordinary restart is enough.